**Checking Google Play after closing a personal Claude account**

A Claude Pro, Max, or Ultra plan purchased through Google Play might still show as active after the personal account has been closed. In that case, cancel the subscription yourself in Google Play. The check is needed because, for these purchases, Anthropic passes a cancellation request to Google Play. That request goes out when you use your Team or Enterprise organization account to open Settings > Account > Close your personal account and pick "Start fresh," the irreversible option that moves nothing into the organization.